# Code review: agent loop for async builds on the Claude Messages API

The loop under review answers slow build calls with a running result (`status: "running"` on the `tool_result`), holds Claude's call to the wait tool until something finishes, and requests structured outputs. Five changes are requested.

**1. The first JSON response is treated as final.** Structured outputs are supported with async tools, but Claude can end its turn while a call is running. Add a schema field that says whether the work has finished, or consult the loop's own list of running calls before returning.

**2. A second block is appended after an empty response.** When the empty response is omitted, the last `user` message still holds the call's first running result, and a message allows one result per call. Once the job is done, overwrite that block with only the final result and keep the job ID:

```json
{"role": "user", "content": [{"type": "tool_result", "tool_use_id": "toolu_01", "content": "Job 12: 227 passed, 1 failed: test_login"}]}
```

**3. The wait answer is deleted during that edit.** Change only the block for the call that has news. A wait call's answer says how that wait ended, so it belongs in the message even next to the new result.

**4. A `tool_choice` of `any` is assumed to start a build.** Forcing works where the model and thinking setting allow it, but the wait tool is one of the request's tools, so `any` may select it. To force the build tool, use `tool` and name it. A choice of `tool` can name the wait tool too.

**5. Nothing protects the cache during long builds.** The prompt cache is lost if a wait outlasts its lifetime. Resend the request that produced the wait call, with `max_tokens: 0`, before expiry. Verify first that this request qualifies, because not all requests can use that value.